Claude itself can help choose what to delegate to Claude Cowork, according to Austin Lau of Anthropic. In his June 3, 2026 article he pointed out that Claude has memory and can search a user's past conversations. Someone still unsure what to hand off can therefore ask Claude which tasks they do most often and which of those to try in Claude Cowork.